**Q: Installed `anthropic[aiohttp]`. Now what line actually makes my Claude client use it?**

Pass a `DefaultAioHttpClient` instance as the `http_client` argument when you create the async client. Both classes are imported from the `anthropic` package:

```python
from anthropic import AsyncAnthropic, DefaultAioHttpClient

async with AsyncAnthropic(http_client=DefaultAioHttpClient()) as client:
    ...
```

Your Claude API calls go inside the `async with` block. The `http_client=DefaultAioHttpClient()` argument is what switches the Anthropic Python SDK's async client to aiohttp in place of its default backend, httpx2. The switch is meant for high-concurrency async workloads, and it depends on the `anthropic[aiohttp]` extra that you already installed.